**Resumable Messages requests and limits**

The request rules and limits of Resumable Messages (beta on the Claude API, header `resumption-2026-10-08`) govern how an unfinished turn is continued with a resumption token. They cover the fields that can change in a resuming request, the token's lifetime and size, and the stops that come with no token. Breaking a rule produces a 400 `invalid_request_error`. The code `resumption_request_changed` means that a field, a beta header, the user profile or a block differs from what the token allows, or that `max_tokens` is too low. Correct the request and send the same token.